**Q: Java: must I rebuild the model, tools and messages from scratch just to alter one field for the next request?**

Copy the current parameters instead. In the Java SDK's tool runner (beta) for the Claude API, `runner.params().toBuilder()` starts from what the runner holds, so you override one field and hand the result to `setNextParams()`. The next iteration sends those parameters unchanged, and the message that was just yielded is dropped. That behavior suits a truncated turn, which you detect through the stop reason:

```java
for (BetaMessage message : runner) {
    if (BetaStopReason.MAX_TOKENS.equals(message.stopReason().orElse(null))) {
        long current = runner.params().maxTokens();
        if (current >= 8192) {
            break;
        }
        long doubled = Math.min(current * 2, 8192);
        runner.setNextParams(runner.params().toBuilder().maxTokens(doubled).build());
    }
}
```